**The pie chart example in fsi-strip-profile**

In the investment-banking plugin of Anthropic's anthropics/financial-services repository, the fsi-strip-profile skill includes a PptxGenJS pie chart example for a company's product mix. It uses `pptx.charts.PIE` and sets `showPercent: true`, `showLegend: true` and `legendPos: 'r'`. Slice colors come from `chartColors`, an array of hex codes. The three product lines and their values are sample data.

```javascript
slide.addChart(pptx.charts.PIE, [{
  name: 'Product Mix',
  labels: ['Footwear', 'Apparel', 'Equipment'],
  values: [68, 29, 3]
}], {
  showPercent: true, showLegend: true, legendPos: 'r',
  chartColors: ['FF6B35', '2C2C2C', '4A4A4A']
});
```